Some AWS accounts should be passed over when choosing where to offer customers zero data retention (ZDR) on Amazon Bedrock, and some retention modes shouldn't be changed without consulting Anthropic. Both cautions come from Enterprise Frontier Safeguards. If an account currently uses it to serve your customers, run ZDR from a different account. If you configured an account or one of its projects for it, your Anthropic account team should hear from you before you alter the retention mode there.